`truegradient-supply-inventory` is the skill in the TrueGradient Planning Analysis plugin for Claude that answers supply and inventory questions. It draws on TrueGradient inventory-optimization data. Its topics include stock on hand, total inventory, days of cover, stockout timing, reorder plans, reorder points and quantities, safety stock and excess.